**Q: After weeks of testing I've lost track of which credentials mcpdo has saved. How do I see them and clean up?**

`mcpdo auth/list` shows the stored credentials. `mcpdo`, the MCP Inspector's experimental connection client, annotates each one with the catalog or connection names it is "known as", and marks it `● live` when an open connection holds it.

To remove credentials, use `auth/clear`:

```bash
mcpdo auth/list
mcpdo auth/clear my-server      # one credential, by store URL or friendly name
mcpdo auth/clear --all --yes    # every credential
```

Keep in mind that `mcpdo` shares `oauth.json` and the secret store with the other Inspector clients.